**`action_templates` message**

`action_templates` is a server-to-client WebSocket message in the Actions Specification (v2) of the Claude Agent SDK email-agent demo. The server sends it on connection, and its `templates` field holds an array of `ActionTemplate` objects. An action template is a user-specific pattern, made of metadata and a parameter schema plus a handler function, that the chat agent later instantiates with precise parameters. In TypeScript notation the message has two fields:

```typescript
{
  type: "action_templates",
  templates: ActionTemplate[]
}
```